Spellbook, a legal AI company building on Claude, tried fine-tuning early and abandoned it, betting instead on the engineering around foundation models. "Most of the value we add is in the harness that goes around the models," CEO Scott Stevenson said in Anthropic's case study. Much of that work goes to handling Microsoft Word, whose formatting specification runs over 5,000 pages of comments, section numbering, and tables. According to Stevenson, lawyers won't use a product that messes up their document formatting.